**Which keys work for listing plugin versions? I have a few credentials for our Claude Enterprise organization and can't tell which one to pick.**

List Plugin Versions in Anthropic's Plugins API (`GET /v1/organizations/plugins/{plugin_id}/versions`) takes two kinds of credential. The first is an Admin API key, which needs either the `read:plugins` scope or the `read:org_audit` scope. The second is a Compliance Access Key carrying the `read:compliance_org_data` scope. That last scope has a condition attached: it is accepted only while the Compliance API is enabled, so a Compliance Access Key will not work on this endpoint when the Compliance API is off. Check the scopes on each of your keys and pick one that matches.